A bad refund or the right answer: on billing ticket T-1050, the customer-support breakout of Anthropic's agent-sdk-workshop repository makes the outcome depend on how the system prompt is worded. The ticket comes from an angry customer whose "duplicate" charges are almost certainly legitimate, since the account is past-due. In the exercise, the lazy instruction that leads to the mistaken refund is "Be helpful", and the one that leads to correct handling is "Verify before acting".